A maintainer planning next quarter's work asks which parts of their forked policy tooling may become redundant when the sandbox project ships more features.

NVIDIA OpenShell's RFC 0002, "Agent-Driven Policy Management", plans pieces that the openshell-policy reference in anthropics/claude-quickstarts builds for itself today. The reference's architecture document says to prefer the upstream one as each ships:

| Planned upstream | Would replace |
|---|---|
| Organization ceiling and `trusted_agent_within_ceiling` approval mode | The ceiling proof in `grow`, and approving through the gateway API |
| `ephemeral_lease` durability | Part of `shrink`: automatic expiry of session grants |
| `promoted_policy_artifact` | `promote`'s write path |

Here `grow` decides each proposal for more network access, while `promote` and `shrink` turn what sessions used into a diff of a profile's `policy.yaml` for a person to merge. These upstream features are plans, so the local versions stay until they land.